Managed Agents keeps thinking, Claude's reasoning before it answers, switched on for every agent and on all models. The service sets the thinking configuration itself, which is why the agent definition contains no `thinking` field for a developer to fill in. Tuning is still possible by setting effort, the control over how many tokens Claude spends, on the agent's model. A session reports thinking through an `agent.thinking` event, and that event has no text.